"Do we really need a formal plan, or can we just bump the version?" asks an engineering manager whose team maintains a Zoom integration for an online tutoring service. The app is several releases old, and the manager will have to explain the upgrade approach to leadership.

The SDK Upgrade Workflow in the partner-built Zoom plugin (anthropics/knowledge-work-plugins repository) lists three situations in which it should be used:

- The customer is multiple versions behind.
- Breaking changes may exist between the current and latest versions.
- A defensible, version-by-version upgrade plan is needed.

The tutoring app matches the first and third outright, and nobody on the team has ruled out the second. The workflow's goal is to move a Zoom SDK integration from an older version to the latest with low regression risk, which is why it plans version by version.